**Q: In Anthropic's StockPilot workshop, is the starting agent supposed to be an example of someone's careless engineering?**

No. The StockPilot workshop from Code with Claude 2026 sets up a made-up scenario in which you inherit an inventory-management agent for an outdoor-gear retailer. Over six months of production use, the agent grew to 12 tools, 3 hardcoded subagents and a 402-line system prompt. The workshop blames none of those individual additions. In its words, "Every piece was a reasonable decision when it was added. The aggregate is the problem." The participant's job is to take that accumulated agent and decompose it into better-placed parts.